**Telling a tool request from a text answer on Amazon Bedrock**

Code that gives Claude tools through the Amazon Bedrock Converse API has to distinguish a plain text reply from a request to run a function. In the second case, the application extracts the tool details and executes the function Claude asked for. The response marks this case at its top level, outside the message content: the `stopReason` field equals `"tool_use"`. A Python check looks like this:

```python
response = client.converse(**params)
if response["stopReason"] == "tool_use":
    parts = response["output"]["message"]["content"]
    # extract the tool information from parts and run the function
```